**Overriding config for one computer action**

Config overrides for the Claude Messages API's computer toolset are defined action by action, with a separate object type for each of the four actions listed here. Overrides for pressing a key (`key`) use `ComputerKeyConfig`, and those for holding one down (`hold_key`) use `ComputerHoldKeyConfig`. On the mouse side, `left_click` is served by `ComputerLeftClickConfig`, while dragging with `left_click_drag` has `ComputerLeftClickDragConfig`.

```
key              -> ComputerKeyConfig
hold_key         -> ComputerHoldKeyConfig
left_click       -> ComputerLeftClickConfig
left_click_drag  -> ComputerLeftClickDragConfig
```